**Is Dovetail the default for customer feedback in the design plugin from Anthropic's knowledge-work-plugins repo? I thought I saw it mentioned.**

Dovetail is mentioned, but it is not the included server. For the user feedback category, the design plugin includes the Intercom MCP server. Dovetail is one of four other options, alongside Productboard, Canny and UserVoice. The plugin's files refer to this category as `~~user feedback`, a placeholder for whatever tool the user connects there. Since any MCP server in that category works, an MCP server for Dovetail or one of the other three can take Intercom's place.